Sometimes the next move in a Claude Managed Agents session belongs to the client, for example when the agent is blocked on a tool confirmation or a custom tool's result. The session then takes only events that settle the work in progress, namely `user.tool_confirmation`, `user.tool_result`, `user.custom_tool_result` or `user.interrupt`. Sending a `user.message` at this point usually works with async tools and otherwise falls outside what the session accepts. A client recognizes the situation by `stop_reason: requires_action`.